**Do I have to pass the beta header myself when listing agents with `ant`?**

*Agents are in beta, so I figured every command needs `--beta` with the right value. What should I pass?*

Nothing is needed. Commands under the `beta:` prefix of the `ant` CLI for the Claude API automatically send the appropriate `anthropic-beta` header for their resource. The `--debug` flag, which prints the HTTP request and response, lets you confirm it:

```bash
ant --debug beta:agents list
```

The request includes this header even though the command never named it:

```text
Anthropic-Beta: managed-agents-2026-04-01
```

Reserve `--beta <header>` for overriding the default, for example to opt into a different schema version.